`toolset_name` travels in both directions when an application handles the Claude API's browser toolset (`browser_toolset_20260801`) itself. Claude's `tool_use` block, the request for a browser action such as `navigate`, carries it with the value `"browser"`. Every `tool_result` the application returns for such a call has to echo the same field and value:

```json
"toolset_name": "browser"
```

The results go in the next `user` message, one per call.